Batching through the Batch API ranks second among the free cost levers for unattended agent work on Claude Platform, behind prompt caching. A free lever is one that reduces spend without touching quality. Typical candidates for batching are evaluation runs, backfills, and scheduled jobs, for example an issue-triage agent that works through bug reports on a recurring schedule.